`/product-legal:matter-workspace new <slug>`, from Anthropic's claude-for-legal product-legal plugin, creates three files once its intake interview is done. It writes `matter.md` from a template, seeds `history.md` with a single "Opened" entry and creates an empty `notes.md`. The skill tells Claude not to switch to the new matter automatically and to ask instead: "Want to switch to `<slug>` now? (`/product-legal:matter-workspace switch <slug>`)"